`GetBatchInference`, in the `aws-external-anthropic` IAM namespace of Claude Platform on AWS, covers more than a batch's metadata. The action also authorizes the route that returns batch results. A Deny on it therefore stops both kinds of read, as in this statement:

```json
{
  "Effect": "Deny",
  "Action": ["aws-external-anthropic:GetBatchInference"],
  "Resource": "*"
}
```

A principal under this denial can fetch neither a batch's metadata nor its results.